Self-hosted Claude Managed Agents is available by request, and the request goes to your Anthropic account team. Some developers already belong to a Claude Console organization that has been granted access. In that case they sign in to the Claude Console at https://platform.claude.com and switch to the organization that holds the access.